**Layout of the short Operations page**

The short Operations page from the morning-plant-pulse skill (Claude for Manufacturing plugin) has nine parts in a fixed order:

1. Header
2. Safety
3. Freshness line
4. Today's decisions
5. Exceptions, covering the whole data window with one card each
6. Day / Week / Month
7. What this report can't show yet, with exactly three items
8. Data problems
9. Footer